**`[]`, `[]string{}`, and `List.of()` in a Bundle repository update**

These are the empty-list values that clear a repository list through Update Bundle Repositories in the Claude Tag API (beta, Claude Enterprise organizations only). The general form is `[]`, Go uses `[]string{}`, and Java uses `List.of()`. The CLI has one flag per list:

```
--repository '[]'
--read-only-repository '[]'
```

The first flag empties the Bundle's write access list and the second empties its read-only list. An emptied list still leaves the access that any removal leaves, such as write access that another of a session's Bundles grants.